**Why generated interfaces look alike, and the prompt that counters it**

Claude Opus 4.5 and Claude Opus 4.6 can build complex, real-world web applications, and their frontend design is strong. Left without direction, however, models can fall back on generic patterns. Users have a name for the result: the "AI slop" aesthetic.

Anthropic's remedy for developers on the Claude API is a system prompt snippet enclosed in `<frontend_aesthetics>` tags. It opens by describing the tendency to the model directly:

```text
<frontend_aesthetics>
You tend to converge toward generic, "on distribution" outputs. In frontend design, this
creates what users call the "AI slop" aesthetic. Avoid this: make creative, distinctive
frontends that surprise and delight.
...
</frontend_aesthetics>
```

After this opening, the snippet gives positive direction in four areas: typography, color and theme, motion, and backgrounds. It then pairs that direction with a list of things to steer away from, so the model has concrete descriptions of what counts as generic:

- Font families that appear too often, namely Inter, Roboto, Arial and system fonts
- Clichéd color schemes, with purple gradients on white backgrounds singled out
- Layouts and component patterns that are predictable
- Cookie-cutter design with no character specific to its context

Typography gets particular attention. The snippet asks for fonts that are beautiful, unique and interesting, chosen to lift the look of the whole interface. Its closing paragraph addresses a subtler problem than the obvious defaults: it tells the model that it still tends to settle on common choices from one generation to the next, and gives Space Grotesk as the example. To counter that repetition, it asks the model to alternate between light and dark themes and to vary both fonts and aesthetics.